`eligibility_list_file_retired` is an error code from the Eligibility Lists endpoints in the Claude API's beta User Profiles area. It arrives with HTTP status 404 and signals that the file of the requested eligibility list version has been retired. The remedy is to list the versions again and download the newest one. Its details object has the type `BetaEligibilityListFileRetiredErrorDetails`, which holds the same code.

```
BetaEligibilityListFileRetiredErrorDetails object
  error_code: "eligibility_list_file_retired"
```